**Q: What are "quality guidelines" in a Claude prompt? Examples, please.**

Quality guidelines are a list of qualities that Claude's output should have. They describe the finished result, and they control attributes such as length, structure and content. For a prompt that requests a short story about a character who discovers a hidden talent, three guidelines could cover those attributes:

- Length constraint: keep under 1,000 words.
- Structural requirement: include a clear action that reveals the character's talent.
- Content specification: include at least one supporting character.

They differ from process steps, the other main way to make a prompt specific, which tell Claude what sequence to follow on the way to its final response.